An iOS or macOS app that calls the Claude API can authenticate with App Attest, and other code running outside a personal computer, CI or a server with an identity provider can use a method such as a Developer API key. A CI job, or a server backed by an identity provider, should use Workload Identity Federation. A script on a developer's own machine relies on CLI sign-in, started by running `ant auth login`. In each case the location of the code selects the Claude API authentication method.